**Q: I run a website. How can I tell when Claude Duet is the one visiting?**

Anthropic designed Claude Duet to identify itself as an agent. As described in its safety post, updated December 10, 2026, there are two signals. Requests that Claude Duet's web browser sends include a distinct User-Agent header, and Anthropic publishes the public IP addresses that Claude Duet browses from. The purpose is to let sites recognize the agent and decide how to treat it. Anthropic says it will keep refining how Claude Duet identifies itself.